**Hi, I'm new to all this. I noticed something called lumnia-requests when looking at the Lumnia plugin for Claude. When is it supposed to come into play, and what would it help me with?**

`lumnia-requests` is one of the components included in the Lumnia plugin from the Claude marketplace. Its description says to use it in two situations: when a user wants outside legal help, or when a user asks about their Lumnia requests, which the description also calls RFPs. The tasks it lists include drafting a request for law firms, answering Lumnia's questions, reviewing and editing the request, and approving it. So if you wanted to write a request for firms and revise it before approving it, `lumnia-requests` is the part intended for that work.